# Worked example: ending "Two Claude Code config files exist" on a shared home directory

Priya uses Claude Code on three Linux hosts that share one home directory. A message appears that begins:

```text
Two Claude Code config files exist: this run uses /home/you/.claude/.config.json, not /home/you/.claude.json.
```

The first file named is the one in use. `.config.json` is an older name for `.claude.json`, and while Claude Code reads it, the contents of the second file are not in effect.

**1. Identify her file.** She runs the check included in the message:

```bash
grep -c -E '"(hasCompletedOnboarding|mcpServers)"' "/home/you/.claude/.config.json" "/home/you/.claude.json"
```

The command prints a count for each file and nothing else from them. The higher count usually marks the file holding her setup, and here `.claude.json` wins. On Windows she would open both files and see which contains `hasCompletedOnboarding` or `mcpServers`.

**2. Update all three hosts first.** Her message names version 2.1.319, so she brings each host to that version or later. An older version can write a moved `.config.json` back.

**3. Stop Claude Code everywhere.** She ends her Claude Code processes on all three hosts.

**4. Move the unwanted file out of its folder.** Moving keeps it recoverable, which deleting would not:

```bash
mkdir -p /home/you/config-backup
mv /home/you/.claude/.config.json /home/you/config-backup/
```

**5. Wait.** Two hosts stop listing the file, but the third still shows it at the old path. She starts Claude Code nowhere until that listing is also clear.

With only one of the two files left in place, the message no longer appears.